**`deny` rules, `ask` rules and `PreToolUse` hooks in Code Mode**

`deny` and `ask` permission rules and `PreToolUse` hooks control the tool calls inside JavaScript that Claude writes in Code Mode, an experimental Claude Code feature. Write them under the tool's usual name, such as `Bash` or an MCP tool's name. Bash rules have a known gap: they match command text, so Claude can run a denied command in a form the rule doesn't match. That gap exists with or without Code Mode. Sandboxing offers limits that don't depend on command text.